**Q: I'm new to this and building a small web app with the Zoom Meeting SDK. It seems simpler to create the signature right in the browser, so I figured that's fine?**

It isn't. The Zoom plugin's Meeting SDK forum-questions reference (in Anthropic's knowledge-work-plugins repository) says to generate the signature server-side only and never to expose the SDK Secret in browser or mobile client code. The SDK Secret is the `sdkSecret` auth input, which the reference marks as server only, so the rule holds for a mobile app just as it does for your web page. Getting this part right is worth the effort, because the same reference names signatures as the most common root cause of Meeting SDK problems.